A subtitle translation worker at a film distributor gets a token from Okta without any error, yet it cannot trade that token for Claude API access. Its request goes to a URL whose path is `/oauth2/v1/token`.

That path is the cause. With no authorization server ID in it, `/oauth2/v1/token` is the token endpoint of the Okta org authorization server. Okta does not publish signing keys for tokens that this server issues directly, so external parties cannot validate them.

Workload Identity Federation (WIF), which exchanges an Okta-signed JWT for a short-lived Anthropic access token, therefore requires an Okta custom authorization server. The `default` server counts as one. The worker should request its token from `/v1/token` under a custom server's issuer URL, either `https://<your-domain>.okta.com/oauth2/<auth-server-id>` or the `/oauth2/default` path. Custom authorization servers need API Access Management enabled in the Okta organization.